An engineer at a sports equipment brand is giving Claude access to a product-spec server. He typed the deployment's settings in by hand, and now the proxy's log shows it refusing an encrypted handshake.

The proxy is part of the stack for MCP tunnels in Claude Enterprise, and the message is `refused inner TLS handshake`. The log line itself carries the value to check, a field named `tunnel_domain`. He compares it with the tunnel's page, which an Owner (Owner or Primary Owner) opens from **Organization settings > Tunnels** in claude.ai. If the two differ, he follows the procedure to correct the wrong tunnel domain or ID. On Helm these settings are `tunnel.id` and `tunnel.domain`, and on Docker Compose they are `TUNNEL_ID` and `TUNNEL_DOMAIN` in `.env`.